**Why the cloud region alone doesn't settle location**

Picking an inference region fixes only part of where conversations live. The user's device persists conversations, so wherever it physically sits counts too. A host used for an SSH remote session counts as well, since it issues the inference requests for that session and keeps the conversation. On Amazon Bedrock, the inference profile's prefix also plays a part alongside the region. Together, these factors determine data residency for Claude Desktop on third-party (3P) deployments whose inference provider is Amazon Bedrock or Google Cloud's Agent Platform.